**procedure-coding (Claude for Healthcare)**

`procedure-coding` is a skill in the Claude for Healthcare plugin, published in Anthropic's GitHub repository anthropics/healthcare. It works from encounter documentation and assigns two kinds of procedure codes: CPT (Current Procedural Terminology) and HCPCS (Healthcare Common Procedure Coding System) Level II. The plugin's README labels everything in the bundle experimental, and that includes this skill. It is not validated for clinical use, and it should not drive patient-care or coverage decisions without qualified human review.